# Worked example: triaging a report with Claude Tag

A message lands in a team's Slack feedback channel: exports are dropping rows with empty dates. An admin has granted the GitHub repository `acme/data-pipeline` to this channel, so an engineer can ask Claude Tag about it right where the report arrived.

**Step 1: ask for either outcome.**

```text
@Claude a user reports that exports drop rows with empty dates. In acme/data-pipeline, is that a bug or intended behavior? If it's a bug, open a draft PR with a fix; if it's intended, explain here what the code does.
```

The prompt covers both branches on purpose. A bug produces a draft fix and intended behavior produces an explanation, so the reporter's thread gets an answer either way.

**Step 2: follow the thread.** Claude clones the repository into an isolated workspace. Progress updates and the final result both appear in this thread.

**Step 3a: the behavior is intended.** Claude explains what the code does. The engineer can then ask about its history:

```text
@Claude in acme/data-pipeline, did the handling of empty dates change recently? Find the commit that changed it, when it landed, and who wrote it.
```

The clone includes the full commit history, so the checkout that answers code questions answers history questions too. When the repository keeps a `CODEOWNERS` file, Claude also reads it to say who owns a path.

**Step 3b: the behavior is a bug.** Claude opens a draft pull request with a fix. Its author on GitHub is the Claude GitHub App, Claude's own identity, and it enters the review queue like any other pull request.